**Got a JavaScript snippet for creating the PKCE values for a Zoom app?**

The PKCE guide in the Zoom plugin (anthropics/knowledge-work-plugins) uses the `crypto` module in a function named `generatePKCE()`:

```javascript
const crypto = require('crypto');

function generatePKCE() {
  const verifier = crypto
    .randomBytes(32)
    .toString('base64url');

  const challenge = crypto
    .createHash('sha256')
    .update(verifier)
    .digest('base64url');

  return {
    code_verifier: verifier,
    code_challenge: challenge
  };
}
```

The verifier, which your app keeps secret, is 32 random bytes encoded as base64url with no padding. The challenge, which goes to Zoom, is the SHA256 hash of that verifier, also digested as base64url. The function hands both back under the names `code_verifier` and `code_challenge`.